**Decision guide: choosing a worker setup for a self-hosted Claude Managed Agents server**

Workers execute the tool calls that an agent makes during a session. The quickstart stack and the Helm charts already run some. If you need your own, these questions settle the setup.

**Is this more than a local experiment?** If so, launch a separate container per session and run `ant beta:worker run` there. Begin with the spawn-script setup for self-hosted sandboxes and alter three items. Leave the environment key out of the container, supply the work item's secret (a credential good for one session) in its place, and set a server address that the container can reach.

**Will you write the worker with an SDK?** Use the latest SDK version. On that version, a tool call that requires approval waits for it, and a call denied by a policy never runs. Earlier versions execute every tool call on arrival. Sample code needs care too: the samples under "Run the SDK worker inside the sandbox" read the environment key. A per-session production container doesn't receive that key, so those samples won't work unmodified.

**Do you already have workers for Anthropic's hosted Managed Agents service?** Reuse them. Supply the polling process with the `ANTHROPIC_BASE_URL`, `ANTHROPIC_ENVIRONMENT_ID`, and `ANTHROPIC_ENVIRONMENT_KEY` values printed by the admin CLI, `cma-server-admin`, and start it with `histchars`, `HISTFILE`, and `INPUTRC` set. Then apply the three production alterations above, and verify that every session image meets the requirements for a custom sandbox image.